**A note to a new teammate about the museum guide's document block**

Welcome to the project. Our guide answers visitor questions from one long exhibition catalogue, using citations in the Claude Messages API. A citation is a pointer from a claim in the answer to the passage that supports it, and all active models support the feature. This is the request in the Python SDK:

```python
client = anthropic.Anthropic()

response = client.messages.create(
    model="claude-opus-5-6",
    max_tokens=1024,
    messages=[{"role": "user", "content": [
        {
            "type": "document",
            "source": {"type": "text", "media_type": "text/plain", "data": catalogue},
            "title": "Ceramics catalogue",
            "context": '{"gallery": "East wing", "edition": 3}',
            "citations": {"enabled": True},
            "cache_control": {"type": "ephemeral"},
        },
        {"type": "text", "text": "Which vases came from the coast?"},
    ]}],
)
```

Only the text under `source` is citable. The model reads `title` and `context`, both optional, but neither can ever become cited content. If a curator wants the edition number to be quotable, it has to go into `catalogue` itself. We keep metadata in `context`, which takes text or stringified JSON, because `title` has a length limit.

The `cache_control` key sits on the top-level document block, which is where it belongs for best performance. Later questions about the same catalogue benefit from the cached content, as long as the text reaches the minimum cacheable length. Please don't try to cache the citation blocks that come back in responses. They can't be cached directly; the documents they refer to can.

You will notice that input tokens rose a little when we enabled citations. System prompt additions and document chunking account for that. The quoted passages we display come from `cited_text`, which isn't counted as output tokens, and isn't counted as input tokens when we send it back in a later turn.